The first draft of a laundromat chain's maintenance checklist reads: generate new signing files, deploy them, tell the admin afterwards. The files secure the path from Claude to the machine-status tools, and the chain supplies them itself.

That order is wrong for a Claude Enterprise MCP tunnel that uses your own certificate authority (CA) and key. Three steps come before any server certificate is issued from the new CA:

1. Print the old CA's fingerprint and record it. It identifies the CA that an Owner revokes later.
2. Create the new CA, for this tunnel only.
3. Add the new CA to the tunnel, working with an Owner.

The admin is therefore involved before deployment. The tool-call test belongs much later on the checklist: run it when each install serves the new certificate.